A support team lead at a travel booking service has never learned a query language and has no patience for building charts. She also distrusts summaries she can't check, because her director always asks which customers said what.

Enterpret's listing in the Claude marketplace speaks to both concerns. It describes the integration as built for Product, CX and support teams, which includes her role. On effort, the listing says: "No dashboards or query language needed. Just ask." On checking, Enterpret states that every insight links back to the real customer conversations behind it. So she connects Enterpret, types her question in Claude in ordinary words, and, by the listing's account, can follow an insight back to the conversations that produced it when her director wants proof.